**I'm writing a multi-tab browser driver for Claude. Can I count on the SDK to catch mistakes in how I report tabs?**

Don't count on it. Your driver describes tabs in its state report (the `_browser_state` method in Python, `browserState` in TypeScript), and the beta browser toolset leaves gaps in checking it. The SDK doesn't verify that tab IDs are unique, doesn't check how many tabs there are, and doesn't always check that one tab is active.

The Claude API does enforce those rules and rejects a report that breaks them. A duplicate tab ID can thus pass through the SDK and be rejected only by the API, so have the driver get these details right before it reports.